**Q: My Claude Code session runs in the Desktop app and I'm controlling it remotely. Is `/fast on` the right way to turn on fast mode?**

Not for that setup. When a Remote Control session runs in the Desktop app or in server mode (started with `claude remote-control`), use the **Fast mode** switch in the model menu at claude.ai/code instead of typing `/fast on`.

Two things to know before you flip it:

- The switch applies right away, so check the cost of fast mode first.
- The session has to be running Claude Code v2.1.340 or later for the switch to work. Because Remote Control sessions execute on your machine, that is the version running the session there.